A graduate student runs long web-research questions through Claude and resends the entire conversation on every call. The requests keep growing, and on long runs they can exceed the 32 MB request-body limit.

The Claude Cookbook's agentic search harness for the Messages API (published June 25, 2026, Python SDK) handles each round trip in two steps. It appends the whole response as an assistant turn. It then drops history older than the latest compaction block, the summary produced by server-side compaction, because the server already discarded that history.

```python
def truncate_to_last_compaction(messages: list[dict]) -> list[dict]:
    for mi in range(len(messages) - 1, 0, -1):
        content = messages[mi].get("content")
        if not isinstance(content, list):
            continue
        for bi in range(len(content) - 1, -1, -1):
            blk = content[bi]
            if isinstance(blk, dict) and blk.get("type") == "compaction":
                trimmed = {**messages[mi], "content": content[bi:]}
                return [messages[0], trimmed, *messages[mi + 1 :]]
    return messages

messages.append(
    {
        "role": "assistant",
        "content": [b.model_dump(exclude_none=True) for b in response.content],
    }
)
messages[:] = truncate_to_last_compaction(messages)
```

The original user prompt is always kept, so the next request still starts with a user turn.